Cox Communications' Claude-based marketing suite drove 55% faster speed to market and 40% higher efficiency, and it saw an early indication of a 2-point lift in conversion, as Cox reported in Anthropic's June 29, 2026 case study. The company redeployed the freed capacity against new growth rather than cutting. On the sales side, SAMI, Cox's Claude-based sales agent, cut the work a seller spends preparing for a call from hours to minutes.